To control the moment your users move to a new model in Claude Code on Amazon Bedrock, pin specific model versions with the `ANTHROPIC_DEFAULT_*_MODEL` environment variables. Without pins, users get the built-in default, and if your account can't reach that default, a session may open on an earlier version or a lower tier than expected. That substitution is Claude Code's fallback, which happens at startup.